Two tools, `ask_lois` and `handshake`, make up the tool list of the read-only connector that brings Filevine's legal AI assistant into Claude. That assistant is LOIS, and the connector offering this pair is the LOIS connector found at claude.com/marketplace/plugins/lois. Using it requires a Filevine account with the LOIS product.